**I inherited the Terraform folder for our Enterprise Frontier Safeguards bucket on Google Cloud. Which messages should make me stop before applying?**

Two kinds, in this beta's customer-owned storage setup.

"Instance cannot be destroyed." or "organization_id differs from the value that Terraform's state keeps" means you should pass the values from the first apply. If the first apply's `organization_id` was itself wrong, change nothing and contact your Anthropic account team.

A grant that "is tainted, so must be replaced." means the plan must not be applied. Check whether that grant is in Google Cloud. If it is, run `terraform untaint` with the grant's address. If it isn't, run `terraform state rm` with the address and apply again.